`{stream}` is the shell variable that holds the file descriptor for session events in the interactive loop of Anthropic's `ant` CLI, used with Claude Managed Agents (beta). It appears three times: `exec` with process substitution attaches the stream to it, `read -u` pulls one line at a time from it, and a final `exec` closes it after the loop. The loop needs `ant` 2.14.1 or later and `jq`.

```sh
exec {stream}< <(ant beta:sessions:events stream --session-id "$SID" \
  --transform '{type,text:content.#(type=="text").text,err:error.message}' --format jsonl)

while IFS= read -r -u "$stream" event; do
  case $(jq -r .type <<<"$event") in
    session.status_idle|session.status_terminated) break ;;
  esac
done
exec {stream}<&-
```